Greta administers AWS accounts for a mid-sized retailer. Her Java developers call Claude through Amazon Bedrock, and she would like them to authenticate with a simple key. The developers have two requests of their own: letting Claude pull in a web page, and returning whole documents from their tools.

Anthropic Java SDK 2.7.0, released 2025-09-10, addressed all three. On the client, it added support for Bedrock authorization using API keys. On the API side, it added support for the `web_fetch_20250910` tool and for Documents in tool results, where a tool result is what the application sends back after Claude calls a tool. Greta can set 2.7.0 as the point from which the Java SDK supports Bedrock API keys, and teams on 2.6.0 or older need to upgrade.